**Q: We run Claude Code through Claude Platform on AWS. A teammate says the advisor works there now. Does that mean one is already running in my sessions?**

Not unless you chose one. Claude Code 2.1.300, released October 14, 2026, added `/advisor` on Claude Platform on AWS, but no advisor runs until you pick one. There are three ways to make that choice: the `/advisor` command inside a session, the `advisorModel` setting, or the `--advisor` flag. If you haven't used any of them, nothing has changed for your sessions. To turn the advisor off, set this environment variable before starting Claude Code:

```bash
export CLAUDE_CODE_DISABLE_ADVISOR_TOOL=1
```

Run `claude --version` to see which version you have installed.